**`max_tokens: 0` and the request to repeat**

`max_tokens: 0` serves as a way to keep the prompt cache during a long wait on an async tool in the Claude Messages API. The request to repeat is the previous one, meaning the request that Claude answered with its call to the wait tool. Send it again with this setting before the cache expires:

```
max_tokens: 0
```

Without it, a wait that runs past the cache's lifetime loses the cache. The technique isn't universal, because some requests can't use `max_tokens: 0`.